**Q: My Remote Control session just says "Claude Code stopped because of a problem with your sign-in or organization settings". That's awfully vague. Where do I find the real cause?**

Look at the terminal where you're running the Remote Control command:

```
claude remote-control
```

In that terminal, find the text `Session failed:` and read the error that follows it. That error identifies the problem. The line shown in the Remote Control session, `Claude Code stopped because of a problem with your sign-in or organization settings`, only tells you the general area, so the terminal output is what you work from.